Keep-alive requests, extra calls that refresh Claude's 5-minute prompt cache during a pause, beat the 1-hour duration on Claude Opus 5.5 and Claude Sonnet 5.5 under two conditions. Only 1 or 2 of every 20 gaps between requests fall between 5 minutes and an hour, and none lasts more than about half an hour. At default effort, Anthropic measured savings of 8% to 13% on Claude Opus 5.5 and 8% to 16% on Claude Sonnet 5.5.